**Q: My Anthropic SDK requests have no `traceparent` header. Doesn't the SDK generate that by itself? Also, can I avoid forwarding baggage?**

The SDK relies on your application's OpenTelemetry propagator, the component that writes trace information into request headers. On each request, the Anthropic SDK uses it to pass trace context to the Claude API in headers such as `traceparent`. When that header is missing, register the W3C trace context propagator with OpenTelemetry.

The same mechanism decides your second question. Baggage is a set of key-value pairs in the W3C `baggage` header, and the SDK forwards it if your propagator writes it. Register only the W3C trace context propagator, and the API receives trace context with no baggage.